**I've read the connector list for the productivity plugin once. Am I remembering correctly that Microsoft 365 covers mail, calendar and office documents, all three?**

Your memory is correct. In the productivity plugin of anthropics/knowledge-work-plugins, Microsoft 365 is the included server for three connector categories: email, calendar and office suite. The plugin's files refer to these through the placeholders `~~email`, `~~calendar` and `~~office suite`, each standing for whichever tool the user connects there. For these three categories, the plugin's CONNECTORS.md names no other options; that column holds only a dash. The remaining categories (chat, knowledge base and project tracker) do list alternatives.